Route keys under `gateway.config.routes` act as subdomains of the tunnel domain in the MCP tunnel Helm chart (Claude Platform, research preview). The value beside each key is the address of an upstream MCP server.

```yaml
gateway:
  config:
    routes:
      docs: http://docs-mcp.internal:8080
      search: http://search-mcp.internal:8080
```

Under this configuration, Claude reaches the first server at `docs.<your-tunnel-domain>` and the second at `search.<your-tunnel-domain>`.